**`401` as the passing result**

`401` is the response that shows an MCP server's token checks work, in the two tests run after setting it up for workload authorization grants from a self-hosted Claude Managed Agents deployment. First, send a working token in which two letters near the end have been swapped. Next, send a valid token that was issued for another audience. The server has to answer `401` both times.